# What Claude receives from an MCP tool

Two things cross from an MCP server to Claude: the tool's definition and the tool's results. The Python code behind the tool is not among them.

## The definition

With version 2 of the MCP Python SDK, a tool is a function marked with `@mcp.tool()`:

```python
@mcp.tool(annotations=ToolAnnotations(read_only_hint=True))
async def find_available_rooms(
    day: date, hour: int, people: int = 1
) -> dict[str, Any]:
    """Find rooms that are available for one hour and seat enough people."""
```

From this function the SDK generates a definition. The function's name serves as the tool's name, the docstring supplies the description, and the type hints fill in the input schema, which lists the inputs Claude can send. Here `day` and `hour` are required because they lack defaults, while `people` falls back to 1. Claude depends on these three parts to call the tool correctly, so a developer should write them with Claude as the reader.

The name above describes a task, finding a room, and not an API endpoint. Inside, the tool calls both `GET /rooms` and `GET /bookings?day=` on a fictional booking API. One tool per task, reaching every endpoint that the task involves, spares Claude the two separate calls that an endpoint-by-endpoint server would require.

## The result

A tool's entire return value enters Claude's context. Fields with no use for the task just occupy space there. The rooms endpoint reports a floor and a cost center for every room, yet `find_available_rooms` sends back only the ID, name and seat count:

```json
{"available_rooms": [{"id": 3, "name": "Room 215", "seats": 12}]}
```